After an `org:admin` federation rule exists, connecting a CI job to it for Anthropic's Admin API is purely environment configuration. The client is built with an empty argument list, and the SDK or `ant` CLI handles both the token exchange and the refresh ahead of expiry. The rule's `fdrl_...` ID goes in `ANTHROPIC_FEDERATION_RULE_ID` and the org UUID in `ANTHROPIC_ORGANIZATION_ID`. The JWT comes from `ANTHROPIC_IDENTITY_TOKEN_FILE` (a path) or `ANTHROPIC_IDENTITY_TOKEN`. The rule's target service account, `svac_...`, may be added as `ANTHROPIC_SERVICE_ACCOUNT_ID`.

```bash
export ANTHROPIC_FEDERATION_RULE_ID=fdrl_...
export ANTHROPIC_ORGANIZATION_ID=<org-uuid>
export ANTHROPIC_IDENTITY_TOKEN_FILE=/path/to/jwt
ant beta:organization retrieve
```